CAMI, short for Content and Audience Mapping Intelligent assistant, is the marketing agent in Cox Communications' "ami" family of marketing and sales agents, named after the French word for friend. Drawing on a shared knowledge base, CAMI generates the campaign brief, plans the work and produces content for each of the 120 micro-industries and eight customer segments that Cox's B2B unit markets to. It takes into account how many products a customer has, how they use them and competitive intelligence about their area, per the June 29, 2026 Claude case study.